**Q: I assumed Kai just feeds raw scanner output straight into a single Claude model. Isn't that the architecture?**

No, on both counts. At the core of the cybersecurity company Kai's architecture is what it calls a harness, a layer of deterministic algorithms that handles raw security data before any of it reaches the model. The harness ingests, cleanses, deduplicates, validates, and chunks that data. Only then does Claude analyze inconsistent findings and extract insights from unstructured data. Kai also does not rely on one model. It routes the work across Claude Sonnet and Opus models, applying whichever is best suited to each task.